**Python: how do I point the Anthropic client at my own OpenTelemetry provider and capture prompts and responses at the same time?**

Put both settings in the `open_telemetry` dictionary when you create the client:

```python
client = Anthropic(
    open_telemetry={"tracer_provider": provider, "traces": {"content_mode": "content"}}
)
```

The `tracer_provider` key selects the tracer provider that gets the SDK's spans. Here `provider` is your `TracerProvider`, the object that creates spans and passes them to your exporter. The `content_mode` key is nested under `traces`, and the value `content` replaces the default `metadata_only` so that prompts and responses are recorded. This dictionary overrides all `ANTHROPIC_OPEN_TELEMETRY*` environment variables, and keys you leave out take their defaults.